**Q: I run marketing for a small software company and I'm new to all of this. If I hook G2 up to Claude, what kind of information can the AI actually boil down for me?**

G2's listing on the Claude marketplace names three things that the G2 MCP server lets AI summarize, all drawn from the G2 platform. One is in-market buyer research, meaning the research done by buyers who are currently shopping. Another is competitive interest. The third is customer sentiment, or how customers feel. The server is the plugin that carries this G2 data into an AI workflow, and the listing describes its Buyer Intent and review insights as real-time.